Ordering an audit report for a Claude API eval comes down to what each issue does to the conclusion. If an issue is likely to make the scores actively misleading, as a split selected by score does, it goes first. If it only adds noise or narrows how far the results generalize, and the conclusion stays the same, it goes afterward. These two groups are the audit's severity levels, and keeping them apart is called distinguishing severity.